**Four different failures, one identical message**

A cancelled approval, an approval page with no organization on it, a restrictive **Who can link** setting and a missing test user look alike to an app in the Claude Platform OAuth linked billing beta. Each produces `access_denied` worded as `the user declined the request`, so the wording can't separate them. A different case is recognizable: when the chosen organization can't approve the app, the person should pick a different one, and `error_description` then reads `the request cannot be approved for this organization`.